A data analyst has a live link to the plant's ERP and also a folder of nightly spreadsheet exports from it, and the two do not seem to use the same item numbers. In Claude for Manufacturing, the `data-consolidate` skill checks how much the keys overlap before it joins a live connector with an ERP export. Where overlap is zero or low, it asks the user which source is authoritative. The answer is saved in the plant's ERP scope for each entity separately, so the question comes up only once. The plugin's example shows how that line can look:

```markdown
- **Source of truth:** items, sales orders - NetSuite connector; work orders -
  MES export
```